Holding a subscription to Wiley journals does not by itself cover lasting AI access to them: once a trial period ends, an existing subscriber has to upgrade. Someone with no Wiley subscription has to take one out, also subject to a trial period. These are the access conditions for Scholar Gateway, Wiley's Beta connector that lets Claude use snippets from scientific research papers.